An application may need Claude to keep information from one conversation and look it up in a later one. The Claude Platform has a tool for that purpose, first released as a beta on September 29, 2025 and usable with no beta header since February 17, 2026. It is called the memory tool.